**Just attached a Claude Tag bundle to our pilot Slack channel. How do I know it's really working?**

Check the settings first, then run a test. In the Claude Tag admin settings, the bundle's page should list the new place (here, your pilot channel) under **Where it applies**, and the channel's page should list the bundle as a row in its **Claude's access** table. Next, give Claude a test task in the pilot channel. Confirm that the task uses the bundle's connections and that the action appears in the connected service's audit log under your service account. Any other workspace or channel that needs the bundle's access must be covered by a place where the bundle applies.